**Q: What does the use-case-triage skill in Anthropic's privacy-legal plugin actually do?**

It gives a quick answer on whether a data processing activity needs an assessment. The skill belongs to the Privacy Counsel plugin (`privacy-legal`) in Anthropic's GitHub repository anthropics/claude-for-legal. Given a description of an activity, it determines whether that activity needs a privacy impact assessment (PIA), needs a mandatory GDPR data protection impact assessment (DPIA), or can proceed. Along the way it surfaces conflicts between the activity and the company's privacy policy, and it routes the user to the right next step. As with everything the plugin produces, the result is a draft for attorney review and not a legal conclusion.